The `/corporate-legal:customize` skill, which adjusts an existing practice profile in the corporate-legal plugin of Anthropic's claude-for-legal repository, gives Claude a first step called "Read the config." Two files are read. One is the plugin's own config, and the other is the shared company profile that sits one directory level above it:

```
~/.claude/plugins/config/claude-for-legal/corporate-legal/CLAUDE.md
~/.claude/plugins/config/claude-for-legal/company-profile.md
```